Two arguments edited, one added, and the 16,000-token output limit kept: that is the whole diff when Anthropic's Python example hands control of reasoning depth from a fixed budget to the model. The edits swap Claude Opus 4.6 for the latest Opus model, Claude Opus 5.6, and swap extended thinking for adaptive thinking. The addition is an effort level, with `high` standing in as a sample choice. All of it happens inside the Claude API call `client.messages.create(...)`:

```python
client = anthropic.Anthropic()

client.messages.create(
    model="claude-opus-5-6",          # was "claude-opus-4-6"
    max_tokens=16000,                 # unchanged
    thinking={"type": "adaptive"},    # was {"type": "enabled", "budget_tokens": 10000}
    output_config={"effort": "high"}, # new
    messages=[{"role": "user", "content": "..."}],
)
```